**Is it safe to append "tokens remaining" after each tool result in an interactive Sonnet 5.5 agent? And are task budgets any different?**

Skip the homemade countdown if users can type while a turn is in progress. Text that lands right after tool results can lead Claude Sonnet 5.5 to suspect prompt injection, and the model may then ignore a genuine user message or ask for confirmation. A custom token or budget countdown can put text in that spot on every tool call.

Task budgets, a Claude API feature in beta, add a comparable countdown, but they haven't been observed to cause this misreading. That is an observation and not a guarantee: if the model starts treating user messages as injected text while a task budget is set, try running the session without the budget.